Maren leads a small backend team that writes TypeScript and already runs everything on Google Cloud. She wants her services to call Claude through Google Cloud, signing in with the Google identities the team already has, and she doesn't want a cut-down version of the API that drops endpoints her code may need later.

The package for this is `@anthropic-ai/google-cloud-sdk`, the Anthropic SDK for Claude Models on Google Cloud (Anthropic managed). That offering is the first-party Claude API served through Google Cloud. The library exposes the full Anthropic API surface, so Maren's team is not limited to a subset, and it authenticates each request with a Google bearer token.

```ts
import { AnthropicGoogleCloud } from '@anthropic-ai/google-cloud-sdk';

const client = new AnthropicGoogleCloud({
  project: 'my-gcp-project',
  workspaceId: 'wrkspc_...',
});
```